**I figured browser use was kind of a dry run, where Claude suggests clicks and nothing really changes. Am I wrong?**

Yes. With the browser use tool (`browser_toolset_20260801`), Claude reads and acts on live webpages. Once your application executes the calls that Claude requests, those actions can have real effects.

There's a second risk on the reading side. Everything a page supplies counts as untrusted input, and your application should handle it that way, whatever the page says about itself. Because of both points, review the browser use tool's security considerations before you deploy anything built on it.